Couples using a wedding-seating planner wait while Claude sorts out who can't sit near whom. The developer fills the gap with rotating canned lines such as "Shuffling tables…" and wants something real.

The Claude API can stream thinking summaries, so the app shows a summary of Claude's reasoning as it arrives and then the answer. Stream the request and set `display` to `"summarized"` in `thinking`, because many models default to `"omitted"`, which returns no text. Pick blocks by `type` and read the seating plan from `text` blocks.

On Claude Opus 5.6 and Claude Sonnet 5.6, each summary arrives after the reasoning ends, no setting changes that, and a block can come back empty. Thinking titles can replace summaries there: `"titles"` needs the `thinking-display-titles-2026-12-01` beta, works only when streaming, and doesn't title every block. Reset client or proxy timers on every event to avoid timeouts.